**Q: I inherited a Python script that prints `channel.settings.enabled` for a Claude Tag channel. The author has left. What is it really reading?**

```python
client = anthropic.Anthropic()

channel = client.beta.organization.claude_tag.slack_channels.retrieve(
    "slch_011CZkZmRt4vNq8sHbYw2KdX"
)

print(channel.settings.enabled)
```

That code calls Get Slack Channel in the Claude Tag API, a beta for Claude Enterprise organizations only. It authenticates with the Enterprise Admin API key in the `ANTHROPIC_API_KEY` environment variable, and the `slch_` string is the API's ID for the channel, found through a lookup by Slack's IDs.

Note what the call leaves out: `include_inherited`. Without that parameter, the response holds only the values stored on the channel itself, and an inherited setting is `null` in the JSON. The printed value therefore doesn't always tell you whether Claude is on. For that, read what applies in the channel.